**How the Jotform connector generates a form**

The Jotform connector for Claude starts from a description. A user says what they want to collect, and Jotform generates a complete form from it. That form is open to revision: the user can refine it through further conversation with Claude. One sample request from Jotform's marketplace listing is "Create an employee satisfaction survey with a 1–5 rating scale, department field, and optional comments."